Yuki has ten test questions and their answers for her code-hosting tool server, scattered across a notes file. She needs to know what form to save them in.

Under the MCP Server Evaluation Guide in Anthropic's mcp-builder skill (anthropics/skills repository), the output of an MCP server evaluation is an XML file. Its root element is `<evaluation>`, which contains `<qa_pair>` elements. A QA pair consists of a question and an answer, so each `<qa_pair>` holds one `<question>` and one `<answer>`. One of the guide's sample pairs looks like this:

```xml
<evaluation>
   <qa_pair>
      <question>Find the repository with the most stars that was created before 2023. What is the repository name?</question>
      <answer>data-pipeline</answer>
   </qa_pair>
</evaluation>
```

Yuki writes one `<qa_pair>` for each of her ten questions inside the single `<evaluation>` element.